**Q: Where do I get the Zoom Video SDK key for Unity?**

Open Zoom Marketplace and follow the path Zoom Marketplace -> Video SDK app -> App Credentials. That is the location given in the Video SDK Unity reference of the Zoom Plugin, a partner-built Claude plugin for planning, building and debugging Zoom integrations.

The value goes in the environment variable `ZOOM_VIDEO_SDK_KEY`, which the reference marks as required. It describes the variable's purpose as "Video SDK credential pair (server use)", so the key belongs to the app's credential pair and is meant for use on the server. The same App Credentials page is where `ZOOM_VIDEO_SDK_SECRET` is found.